Working from old notes, Mateo wrote error handling in his MCP client that branches on names like `EventNotFound`, `TooManySubscriptions` and `SubscriptionNotFound`.

Those names belong to an earlier draft, which minted seven codes scoped to events. The MCP Events Extension as accepted (SEP-3415, created 2026-10-05, status Final) uses five general-purpose error codes that carry their specifics in a typed `data` discriminator, alongside the base `InvalidParams`. Static request errors fold into `InvalidParams`. Mateo's client can still distinguish every case it acts on, by code, by method or by `data`. The change keeps the shared error range uncluttered and lets future SEPs reuse codes.

Whether to allocate new codes at all, or fold them into `InvalidParams`, remained an open question in the proposal. The current MCP specification holds the authoritative requirements.